**Our data sits in Snowflake and our sales team lives in Salesforce. Is there a Claude partner that covers both?**

Accelerize360 Inc describes itself as a Salesforce and Snowflake consultancy, and it is listed at the Select tier among the Claude Marketplace service partners. The firm says it helps businesses harness trusted data and strengthen their relationships with customers. Its stated range of work runs from data innovation and customer segmentation through to AI agents built on reliable data.